Whether a fix is paid for once or the damage returns in every long session decides how to treat an edit that costs Claude Mythos 5.1, or another Claude API model with preserved thinking, its earlier reasoning. Causes that stop breaking after a single repair fall in Tier 0 (Fine), Tier 1 (Accidental) or Tier 2 (Fixable). Causes that keep costing on each conversation reaching them need measurement before a decision, and they are Tier 3 (Recurring) and Tier 4 (Stop). The sorting comes before the planning.